A finance analyst at a training company, Kwame has been asked how sales performance is moving over time and how it compares across the business. The numbers live in Zoho CRM, and he only needs to read them.

In the Windsor.ai for CRM plugin from the Claude marketplace, the skill that matches is `crm-insights`. It does four things with the performance data in a customer relationship management (CRM) system: it reports, ranks, compares and trends it, working through Windsor.ai. Its coverage spans all six CRMs the plugin supports, namely HubSpot, Salesforce, Pipedrive, GoHighLevel, Zoho CRM and ActiveCampaign, so Kwame's system is included. Trending addresses his question about movement over time, while ranking and comparing address the other half. The skill's description says to use it when the user asks about contacts and companies, among other topics.